`container` holds a `skills` list in a Claude Messages API request, and each item in that list identifies one Agent Skill, a folder of instructions, scripts, and resources for Claude. An item needs `type` and `skill_id`. It may also carry `version`, which pins the Skill to a specific version. The code execution tool must be in `tools` as well. These Python arguments select the Anthropic `xlsx` Skill:

```python
container={
    "skills": [{"type": "anthropic", "skill_id": "xlsx", "version": "latest"}]
},
tools=[{"type": "code_execution_20250825", "name": "code_execution"}],
```